**Code review question: a teammate lowers `remaining` after every request, and our loop resends the whole history. Approve it?**

I wouldn't. The `task_budget` object in the Claude API (beta, header `task-budgets-2026-03-13`) has three fields, `type`, `total` and `remaining`, and only `remaining` is optional. Its job is to carry the budget remainder over from a prior request; leave it out and it defaults to `total`.

Decrementing it while also resending the full conversation hands the model an under-reported budget. The countdown that a supported model such as `claude-opus-5-6` sees then falls faster than it should, and the model finishes earlier than the budget really allows. For a loop that resends full history, omit the field:

```python
output_config={"task_budget": {"type": "tokens", "total": 64000}}
```